**Q: I'm starting on Anthropic's single-agent-loop-kit. What is Step 1 supposed to produce?**

A score. The kit helps move a multi-agent system (a router or orchestrator in front of specialist subagents) toward one agent loop that loads skills and tools on demand, and Step 1 of its skill is called Baseline. In that step Claude measures the system as it is today, so that every later change has something to beat. The step also sets the order of work for getting that score: Claude reuses the evals your team already has first, and builds only what is missing. The missing part can be all of it, so a team with no evals at all still goes through the same step.